# Protocol deviations in the clinical-trial-protocol skill

The clinical-trial-protocol skill, in Anthropic's life-sciences repository on GitHub, guides Claude in drafting clinical trial protocols. Its instructions for Section 10.10 of a protocol define a protocol deviation as any departure from protocol procedures, from the inclusion/exclusion criteria, or from good clinical practice.

Deviations fall into two classes. A major deviation affects the safety, rights or welfare of a participant, or it affects data integrity or the study results. The skill's examples are the enrollment of an ineligible participant, administration of the wrong dose, failure to obtain informed consent, and failure to report a serious adverse event (SAE). A minor deviation leaves safety, rights and data integrity untouched. A visit held outside its window counts as minor if that is clinically acceptable, and so does a minor documentation error.

The class determines how a deviation is reported. The sponsor receives all deviations, but major ones must reach it immediately, within 24 hours, while minor ones travel by routine reporting along with data transmission. Major deviations are also reported to the Institutional Review Board (IRB) according to that board's requirements, typically within 5-10 days. The site maintains a deviation log as documentation.

Management has four parts in the skill's guidance. Root cause analysis investigates why the deviation happened. Corrective action is implemented to prevent recurrence. Preventive action identifies and addresses potential deviations before they occur. Trend monitoring tracks deviation rates so that systemic issues can be identified.

Deviations can also reach the statistical analysis. A participant with a major deviation may be excluded from the per-protocol (PP) population.